**Questions and answers: long-running and remote work in Claude Code**

*A line in my transcript says "Claude resuming /loop wakeup". What is it?*
It marks a wakeup from the `/loop` command. Claude Code 2.1.113 (April 17, 2026) introduced that label for clarity.

*How do I cancel wakeups that have not happened yet?*
Press Esc. The same 2.1.113 improvement made Esc cancel pending `/loop` wakeups.

*Can a stuck subagent leave me waiting with no message?*
That was the earlier behavior, in which a subagent that stalled mid-stream hung silently. Release 2.1.113 replaced the silence with a clear error after 10 minutes.

*What did Remote Control gain in that release?*
Remote Control lets mobile and web clients work with a Claude Code session. Two things reached those clients in 2.1.113: the `/extra-usage` command began working from them, and they became able to query autocomplete suggestions for `@`-file mentions.

*My session has grown very large. Did resuming it get any better?*
Yes, in two steps. Claude Code 2.1.116 (April 20, 2026) made `/resume` significantly faster on large sessions, with gains of up to 67% on 40MB+ sessions. Two days later, 2.1.117 (April 22, 2026) had `/resume` offer to summarize a stale, large session before re-reading it.

*Was that summary offer new to Claude Code as a whole?*
No. The `--resume` command-line flag already behaved that way, and 2.1.117 brought the `/resume` slash command in line with it.